A merchant selling on several marketplaces may want to see which sales orders are still open, what status each order has and how fulfillment is going across those marketplaces. For Bling ERP users, these checks can be made from Claude through Bling MCP, a Model Context Protocol connector in the Claude marketplace. Among the tools it lists are `getSalesOrder` and `createSalesOrder`.